A tab title can be short, free of forbidden characters, and still carry a prompt injection, so passing the Claude API's validation does not make page content safe. The validation covers form only: 4,096 characters at most for any `tab_id`, `title`, or `url`, with no newlines, other control characters, or Unicode line or paragraph separators, and no more than 100 tabs and 200 state changes per report. These are the enforced limits on the `browser_state` block in the browser use tool (`browser_toolset_20260801`).